**Claude Sonnet 5 effort extremes. When `low`, when `max`?**

These are the two ends of the effort scale, which trades intelligence against token spend.

`max` gives absolute maximum capability, and it puts no constraints on token spending. Leave headroom in `max_tokens` when you run it, so thinking and tool calls have room.

`low` should be reserved for short, scoped tasks and for latency-sensitive workloads that are not intelligence-sensitive. It comes with a caveat: Claude Sonnet 5 respects effort levels strictly, especially at the low end, so a moderately complex task run at `low` carries some risk of under-thinking.

Most use cases belong at neither end. The default `high` balances token usage and intelligence, and `xhigh` is the recommended level for the hardest coding and agentic work.